Once an incident is mitigated, a write-up is needed that someone with no background can read on one screen. Its parts are what happened, numeric impact, detection, a timeline including durations, the reason, the fix, owned follow-ups and a single before/during/after chart. The material comes from the incident channel, the alert thread and live data, and the layout follows the team's own template when the shared oncall memory contains one. Editing and publishing remain with a person. In Anthropic's claude-tag-oncall plugin, the skill that drafts it in the incident channel is `incident-postmortem`.